**Finding edits to an agent memory document in the compliance feed**

When the content of an agent memory document changes, or the document's path changes, the Claude Compliance API logs the change in the feed served at `GET /v1/compliance/activities`. Code that reads such a record can count on knowing which memory changed (`memory_id`) and which store it belongs to (`memory_store_id`), since both fields are required. It should tolerate a missing or null `memory_version_id` or `workspace_id`, because those two are optional. Both kinds of edit appear under one activity type, `platform_memory_updated`.